**If I can't re-render the system prompt, how do I give Claude a new operator-level instruction that actually has weight?**

Append a `role: "system"` message to `messages`, after a user message:

```json
{"role": "system", "content": "From now on, run the tests before every commit."}
```

In the Claude API, a mid-conversation system message has system-prompt authority, so it is as strong as re-rendering the prompt. Unlike a re-render, it invalidates no earlier `thinking` blocks on models with preserved thinking, where each block is checked against the conversation that produced it. The message does join the record used to check later blocks, so persist it with the transcript and replay it unchanged. A plain one needs no beta on Claude Fable 5.2.